Imagine a person taking their time over an approval prompt for a custom tool in Claude Managed Agents (beta). Meanwhile further calls queue up unanswered, and the session is interrupted or the server archives the calling thread, which closes the call being reviewed. The person approves, and the client executes the tool for a call that is no longer open. Both effects come from the same design: a client loop that handles tool calls one at a time, finishing each `agent.custom_tool_use` event before reading the next.